# A conversation before enabling EFS on Google Cloud

*Two engineers are planning Enterprise Frontier Safeguards (EFS), a beta offering, for a workspace on Claude Models on Google Cloud (Anthropic managed).*

**Mira:** What would end up in our bucket?

**Tomas:** Customer-owned storage accepts three categories. There is Sealed Safety Data, which is prompts, responses, and model reasoning encrypted in Anthropic's format. There are Transcripts. The third is Safety Correspondence, meaning Safety Cases, Safety Notices, and our Safety Case Responses.

**Mira:** Which one do our analysts open when they want to see an exchange?

**Tomas:** The Transcript. It is a readable copy of a prompt and response, made for our team.

**Mira:** Could we use the bucket for the sealed data alone and leave Transcripts elsewhere?

**Tomas:** Not on this platform. Claude Models on Google Cloud (Anthropic managed) requires our own storage for Transcripts and Safety Cases, on top of Sealed Safety Data.

**Mira:** Suppose we use a Google Cloud Storage bucket. What do we build?

**Tomas:** Four things, all in our cloud account: the bucket, an encryption key, custom roles, and grants to Anthropic's accounts.

**Mira:** Is the key how Anthropic gets in?

**Tomas:** No. The key's job is to encrypt the bucket. Anthropic's access comes from the grants.

**Mira:** And the setup itself?

**Tomas:** We turn on EFS for the workspace and choose the storage and key it will use. Claude Platform on AWS follows that same outline.